One setup for a Claude API workload scores better on the eval, another is cheaper, and the pre-selected timing test finds no difference in seconds between them. The better-scoring setup is chosen, because quality ranks ahead of cost. Cost comes second, and the number of changes from the baseline comes third, with fewer preferred. A measured latency search treats such setups as tied and settles them by rule 5, "how a tie is settled".